# Saved replies for a platform help desk: self-hosted Claude Managed Agents

These replies answer common tickets about self-hosted Claude Managed Agents and the browser console that its server serves.

**Ticket: "How do we get self-hosted Claude Managed Agents?"**
Contact your Anthropic account team to request access. If one of your Claude Console organizations has access already, sign in at platform.claude.com and switch to that organization.

**Ticket: "What is the console's URL?"**
Use the address that your applications call. For applications calling `https://cma.example.com`, open `https://cma.example.com/` and click **Continue with SSO**. Administrators who just finished sign-in setup should do the same, because opening the console and signing in is how the setup is checked.

**Ticket: "Sign-in worked at `localhost` but not from another machine over HTTP."**
That is expected. Plain HTTP supports console sign-in only at `localhost` or `127.0.0.1`. Every other address needs HTTPS, supplied by a proxy that terminates TLS in front of port 8400.

**Ticket: "We added the redirect URI. Is the identity provider finished?"**
One setting remains on the same application, the one registered for the terminal login. Allow the server's origin for cross-origin (CORS) requests. Enter it as `https://cma.example.com`, with no slash at the end, even though the redirect URI is `https://cma.example.com/`.

**Ticket: "I only want to evaluate the console on my laptop."**
The administrator's sign-in setup can wait. The release has a mock sign-in provider for trying the console on one machine. Once colleagues need to sign in from their own machines, an administrator sets up single sign-on, serves the console over HTTPS, and adds the console's address to the identity provider application.